**Q: I've got several Claude Code sessions working in the background at once and I'm losing track. Is there some kind of overview screen, ideally one I can limit to a single project?**

That screen is agent view, and `claude agents` opens it. Agent view is where you monitor parallel background sessions and dispatch them.

To narrow the list, pass `--cwd <path>`. Only sessions started under that directory are shown:

```bash
claude agents
claude agents --cwd ./my-project
```

Opening agent view requires an interactive terminal. For scripting, `claude agents --json` prints active sessions as a JSON array.